A support lead at a project-management company gets a ticket: a task changed status while a customer was clicking around a server-provided board inside the company's assistant. The engineers want a way to see what such a board asked the application to do.

If the board is delivered with MCP Apps, the interactive UI extension to the Model Context Protocol (MCP), that traffic can be recorded. SEP-1865 (created 2025-11-21, Final) lists auditable messages as a security mitigation: all UI-to-host communication goes through loggable JSON-RPC. The host is the application that renders the UI iframe, in this case the company's assistant.

The engineers can log the JSON-RPC messages that arrive from the iframe and consult that record when a similar ticket comes in. The SEP preserves the design as accepted; the current specification has the authoritative requirements.